**Sending an MCP message that gets no reply**

Sometimes one side of a Model Context Protocol (MCP) connection only needs to tell the other side something, with no result or error coming back. The direction can be client to server or server to client. Under the 2026-07-28 revision of MCP, replying to such a message is prohibited at the MUST NOT level, so an implementation that answers it violates the protocol. The JSON-RPC message type used for this one-way communication is the notification.